# Questions about conflicting instructions in Claude Agent SDK agents

**My project CLAUDE.md asks for tabs and my personal one asks for spaces. Which one does the SDK drop?**

It drops neither. A `CLAUDE.md` file holds persistent instructions for the agent, and the levels at which these files exist are additive. When a project file and a user file are both loaded, the agent sees the two together.

**Does the project level win automatically?**

No hard precedence rule exists between levels. If two instructions clash, the result depends on how Claude interprets them.

**How do I find the instruction that conflicts with my project file?**

Look at `settingSources` (`setting_sources` in Python), the option that picks which filesystem settings load. If it includes `"user"`, read `~/.claude/CLAUDE.md` and the rules in `~/.claude/rules/*.md`. If it includes `"local"`, read `CLAUDE.local.md` in the working directory, then any `CLAUDE.local.md` in the directories above it. An omitted option loads both of these sources along with `"project"`.

**What is the fix?**

Either edit the files until they agree, or declare the precedence yourself in the more specific file. A sentence like this one does the job:

```text
These project instructions override any conflicting user-level defaults
```

**Can I supply context without any CLAUDE.md file?**

Yes. The `systemPrompt` option injects context into the agent directly. CLAUDE.md remains the better choice when interactive Claude Code sessions and your SDK agents should work from the same context.